**Go example: an email tool that requires approval**

*Could someone show a full tool definition for the Go SDK's runner where sending mail needs sign-off first?*

Build it with `toolrunner.NewBetaToolFromJSONSchema`, part of the beta tool runner in the Claude API Go SDK. It takes a name, a description and a handler, and generates the input schema from struct tags. The handler opens with the approval check:

```go
type SendEmailInput struct {
    To string `json:"to" jsonschema:"required"`
}

sendEmailTool, err := toolrunner.NewBetaToolFromJSONSchema("send_email", "Send an email",
    func(ctx context.Context, input SendEmailInput) (anthropic.BetaToolResultBlockParamContentUnion, error) {
        if !approved(input.To) {
            return anthropic.BetaToolResultBlockParamContentUnion{}, fmt.Errorf("denied by the user: %s", input.To)
        }
        if err := sendEmail(input.To); err != nil {
            return anthropic.BetaToolResultBlockParamContentUnion{}, err
        }
        return anthropic.BetaToolResultBlockParamContentUnion{
            OfText: &anthropic.BetaTextBlockParam{Text: "sent to " + input.To},
        }, nil
    },
)
```

You supply `approved` and `sendEmail`. Make `approved` safe for parallel calls, because one turn's handlers run concurrently.